**We send `includeContext: "thisServer"` in our sampling requests. What's the replacement, and how long do we have?**

According to SEP-2596 (created 2026-04-17), the Model Context Protocol's feature lifecycle and deprecation policy, the values `"thisServer"` and `"allServers"` are Deprecated. `includeContext` is a parameter of `sampling/createMessage`, and the migration path is either to omit the field or to set it like this:

```json
"includeContext": "none"
```

The two values have no independent removal clock. SEP-2577 deprecates the Sampling feature as a whole, and `"thisServer"` and `"allServers"` follow Sampling's deprecation schedule. They are removed no later than Sampling itself, so Sampling's timeline is the one to watch when you plan the change.